**The environment Job logged an error. Which errors justify removing the Secret?**

*After a database restore of self-hosted Claude Managed Agents on Kubernetes, `helm upgrade` failed. I'm nervous about deleting anything that holds a key.*

Only one does. Look in the log of the Job that checks the environment's key for a line of this form: `Secret {namespace}/{name} records key {key}`. If it's there, delete the Secret that it names:

```bash
kubectl -n <namespace> delete secret <name>
```

With any other error, leave the Secret in place and fix that error instead. Finish by running the server's `helm upgrade` once more. It recreates a deleted Secret, and the recreated Secret holds a new environment key, not the one you removed.